Options missing from the documentation, options a program accepts yet never reads, and documented defaults that are wrong all show a gap between docs and code. Claude is instructed to note each such mismatch right away during the inventory of config-file and CLI options. The instruction appears in step 1 of the Configuration Interaction Audit, the third stage of the attack-surface-analysis pipeline in the Claude Security plugin for Claude Code.